**Q: I'm new to this. Can Claude help me with financial plans, or pull up a summary of a household?**

Claude for Financial Advisors, Anthropic's suite for advisors, has a connector for each of those jobs. The Conquest Planning connector brings Conquest's planning engine, called Strategic Advice Manager, into Claude. Advisors can use it to create new client plans, review and apply strategies, update existing plans and prepare for client meetings in one place. The Envestnet connector lets advisors summarize Tamarac accounts and households in natural language, and it provides a financial plan snapshot from MoneyGuide.